**What the fraud review agent sees of a MongoDB document**

The agent in the Claude Cookbook's MongoDB Atlas example for Claude Managed Agents does not receive whole stored documents. For the transaction under review it gets every field except the embedding vector and MongoDB's `_id`, filtered by this Python expression:

```python
{k: v for k, v in doc.items() if k not in ("embedding", "_id")}
```

That exclusion happens in the handler for `get_transaction`. Each earlier case offered as precedent is cut down by an allow list instead: `transaction_id`, `text`, `amount`, `sender`, `recipient`, `decision` and `score`. Those precedents come from the `hybrid_search_similar_frauds` handler.